After moving her scripts to the company's Microsoft resource, a platform developer finds that her usual address override and her extra request headers have stopped having any effect.

This is how `ant`, the official Claude Platform CLI, treats Claude in Microsoft Foundry. Foundry credentials go only to the Foundry resource, so `--base-url` and `ANTHROPIC_BASE_URL` are not used. `ANTHROPIC_CUSTOM_HEADERS` is not applied on Foundry either.

To direct requests to another URL, she uses the Foundry-specific setting: the `--foundry-base-url` flag or the `ANTHROPIC_FOUNDRY_BASE_URL` variable. Two conditions apply. She sets it in place of the resource, so it stands in for `ANTHROPIC_FOUNDRY_RESOURCE` or `--foundry-resource`. The URL that she supplies must also include the `/anthropic` path.